**Q: I keep drafting things with Claude and then pasting them into another editor so my coworkers can weigh in. Is there a way to skip that step?**

Yes, Claude Docs covers that workflow. It lets you write living documents with Claude and the people you work with. Ask for a doc in any conversation, and Claude asks clarifying questions up front, drafts the doc in front of you, and leaves comments explaining its choices. From there you can edit the doc yourself, ask Claude for the next pass, and share it by link, without moving the work into another tool. Claude Docs is available on Free, Pro, Max, Ultra, Team, and Enterprise plans. It's on by default, with Enterprise's default starting October 15, 2026.